**Prompt-grader drift: two examples**

Prompt-grader drift means an eval's grader rewards something other than what its prompt requests. In one common form, the prompt says "at least X" while the grader passes only results strictly greater than X, so exactly X fails despite meeting the request. In another, the prompt asks for an explanation but the grader inspects only the number. Either mismatch penalises models that follow instructions, which distorts comparisons between models or prompts for a Claude application.